An alert fires at a payroll-chatbot vendor: a status field that was empty on Monday is populated again for a customer the team had downgraded. Nobody touched the account, and an engineer suspects a bug.

A second approval can explain it. On Claude Platform, the `programs.efs` field on a user profile (`Programs.Efs` in C# and Go) reports Enterprise Frontier Safeguards (EFS) status. A platform's eligibility mark isn't the only route to approval, because Anthropic can also approve the customer's own application. Removing the platform's mark doesn't end that approval, so the field can keep its value or regain it.

In that case, moving the traffic is what ends EFS through the vendor. The engineer should confirm that the customer's requests go through the workspace without EFS, still carrying the user profile ID.